In a Java architecture-portfolio app that uses Claude, one class shows the name of each attached file and another reads the time limit on a request. Moving from v2 to v3 of the Anthropic Java SDK breaks both, in different ways.

`filename()` and `mimeType()` on `McpResourceFile`, `detail()` on `CredentialSource`, and `body()` on `HttpRequest` keep their names but return an `Optional`. In v2 each returned the value itself, or `null` when there was none.

```java
Optional<String> filename = file.filename();
if (filename.isPresent()) {}
```

The `RequestOptions` getters also return an `Optional`, and they lose their `get` prefix. `getTimeout()` becomes `timeout()`, and the other four are now `responseValidation()`, `followRedirects()`, `fallbackState()`, and `openTelemetry()`. The time-limit code therefore needs both the new name and an `isPresent()` check in place of its null check.